A game developer tends to work in long weekend stretches, and he dislikes having a session with Claude cut short by a cap that is counted over a few hours. He wants to know whether any subscription removes that short-window cap.

Claude's Ultra plan, the name Anthropic gave to Max 20x on October 30, 2026, has no five-hour limit for verified accounts. The five-hour limit is an allowance of usage measured every five hours, which the $100 Max plan has. The condition matters for him: if his account isn't verified yet, a temporary limit applies on Ultra. He should therefore check whether his account is verified before counting on an uninterrupted stretch. Ultra's usage is still measured weekly, at 10 times the Pro plan's usage every week, and Anthropic states that additional usage limits may apply.